A beekeeping-supply shop lets Claude query hive-part inventory on an internal server, and its developer wants to sketch which parties touch that traffic on the way. She uses MCP tunnels on Claude Platform, the link between a workspace and private Model Context Protocol (MCP) servers.

Her sketch should mark the feature as not eligible for zero data retention (ZDR). The detail Anthropic gives alongside that status is that MCP tunnels are a research preview. For the data-flow boundary and the subprocessor details, the place to read is the Security model section of the MCP tunnels on Claude Platform page.

One party to draw is Cloudflare, the subprocessor that provides the outbound transport. It cannot read MCP request or response payloads, but it receives connection metadata: the egress IP address and fingerprint of the host running cloudflared (its tunnel connector), connection timing, byte volume and the tunnel's `*.tunnel.anthropic.com` subdomain.